**Aging buckets, tax-free sales and a labor ratio**

Three buckets, 0-30, 31-60 and 61+ days past due, sort open invoices into an accounts receivable (AR) aging view. Adding up invoice totals with tax excluded gives sales, and dividing payroll expense by net revenue gives labor percent. All three definitions pull from QuickBooks, and they make up the metrics of "Monday operating pack", a sample report spec in the report-builder skill of Anthropic's Small Business plugin.